# Configuration review: admin settings for a v19.56994.1 rollout

An administrator of a third-party (3P) Claude Desktop deployment proposed these settings for the move to v19.56994.1 (2026-12-22).

```text
strictPluginOnlyCustomization     ["mcp"]
disabledBuiltinTools              add mcp__session_info__list_sessions
                                  add mcp__session_info__read_transcript
allowedEgressHosts                keep
coworkEgressAllowedHosts          delete
chatAdvancedFileAnalysisEnabled   keep
```

**`strictPluginOnlyCustomization`: right value, check the order.** This key was new in the release, and `["mcp"]` keeps out MCP servers from users' and repositories' Claude Code files. Update all devices to 19.56994.1 first, then set it. A server in `managedMcpServers` has the same effect, but only until January 6, 2027, at the earliest, so it is no lasting substitute.

**`disabledBuiltinTools`: confirm the side effect.** The release added search of earlier chats, in which Claude reads a chat when the user refers to it. These two entries were the admin's way to turn that off, but they turn off projects' main chats too. An individual can instead switch off "Search and reference chats" in Settings.

**`coworkEgressAllowedHosts`: don't delete it yet.** It is the old name of `allowedEgressHosts`. Versions before 19.28495.0 read only the old name, which is why the Setup window's macOS and Windows exports and the policy templates began to list renamed settings under both. The two values have to be the same.

**`chatAdvancedFileAnalysisEnabled`: drop it.** The release removed this setting as a breaking change, and `desktopHome` replaced it. Versions from 4.16336.0 on have ignored it since December 17, 2026.